**Was Rising Academies planning to take Rori further, for instance beyond one student per chat?**

Yes. When Anthropic published its case study, Rising Academies was expanding Rori, its Claude-supported math tutor for students, to more countries and was developing open-ended lessons beyond its core curriculum. Group use was described as a vision rather than a shipped feature. Owen Henkel, Product Manager at Rising Academies, said his vision included group chats where "Rori is one member in a conversation with multiple students." At that point Rori had a large number of users in Ghana, Sierra Leone, Nigeria, Kenya and Rwanda.